Tomás maintains a job runner at a publishing house. It should release a manuscript report once the agent's work on it is over, but it waits forever whenever the work ends in anything other than success.

In Claude Managed Agents (beta API), each entry in a session's `outcome_evaluations` array tracks one defined outcome, and its `result` gives the state. Three states are still in progress: `pending` before the agent begins work, `running` while it produces or revises, and `evaluating` while the grader scores. Four are terminal: `satisfied`, `max_iterations_reached`, `failed` and `interrupted`.

His runner must stop waiting on all four terminal values, not just `satisfied`. The `completed_at` field offers a compact test: it is null while the outcome is `pending`, `running` or `evaluating`, and it records the date-time at which a terminal result was reached. He can then read `result` to learn which ending occurred.